"The prose quotes the block" is the first of three checkable conditions in `computed-figures.md`, the shared numbers rule of Anthropic's Claude for Manufacturing plugin. The block is the figures block, a code-produced table with one row per reported figure. Under this condition, a number that appears in the narrative, in a table or in a headline also appears in the block with the same value. The file calls a number in the prose with no row in the block a defect.